**Did the cheaper Claude setup in that hard-eval migration count as a win or a loss? I need a one-word answer for my manager.**

A single word would mislead here, because the measured frontier-hard cost migration ended with three separate findings:

1. **Cost:** the cut was firm. Fresh-run means came in at -43% against the old-model baseline on the eval harness's ledger.
2. **Mean quality:** it was comparable to the baseline within noise.
3. **Consistency:** results were noisier than the baseline. The identical configuration scored 11, 6 and 11 out of 20 across three fresh confirm runs and failed its pre-registered stability clause.

Give your manager all three. Reporting only the first two hides the added variance, and reporting only the third hides a real saving.